**Does pairing a new workspace replace the old one?**

An admin whose organization already had Claude running in one Slack workspace may wonder whether connecting a second workspace to Claude Tag pushes the first one out. It does not, and the organization ends up with both. This holds for organizations that used the earlier Claude in Slack app: the newly paired workspace joins the existing workspace instead of replacing it.